**Canopy's shared types, bundler and UI libraries**

Canopy, the app generated by the agent in riv2025-long-horizon-coding-agent-demo, defines its shared types as Zod schemas in the `shared/` package, which is the source of truth for those types. Its build bundler is esbuild, used via the CDK `NodejsFunction`. For UI components Canopy uses shadcn/ui, Radix UI and lucide-react. Drag and drop comes from @dnd-kit, and charts are drawn with Recharts.